Viktor, a backend developer on Linux, already has a script called `block-rm.sh` that rejects destructive commands. He wants it to cover the shell commands that skills run while loading in Claude Code, and he needs the exact configuration.

The `PreSkillShellCommand` hook event runs before those injected commands and requires Claude Code v2.1.332 or later. On macOS and Linux, this entry in `.claude/settings.json` runs the script in exec form:

```json
{
  "hooks": {
    "PreSkillShellCommand": [
      {
        "matcher": "Bash|PowerShell",
        "hooks": [
          { "type": "command", "command": "${CLAUDE_PROJECT_DIR}/.claude/hooks/block-rm.sh", "args": [], "onFailure": "block" }
        ]
      }
    ]
  }
}
```

The matcher covers both tools that run injected commands, and `onFailure: "block"` stops the command if the script fails or times out. His teammates on Windows have to replace the `command` and `args` values with Windows ones.